An accounting firm had switched Cowork off in Claude Desktop with `coworkTabEnabled` set to `false`. On November 11, 2026, a bookkeeper on version 4.4212.0 launched the app and found Cowork on. The administrator, Graham, had changed nothing.

Claude Desktop v4.4212.0 (2026-10-29) made a breaking change to the `desktopHome` key, which Graham had never set. At launches after 12:00 PM PT (20:00 UTC) on November 10, 2026, that release reads an unset key as `standard`: Unified Claude opens with Cowork on, even where `coworkTabEnabled` is `false`. In version 4.29, an unset key did so only where Cowork was already on.

Under `standard`, `chatTabEnabled` and `chatAdvancedFileAnalysisEnabled` have no effect either. Because the change concerns an unset key, `desktopHome` is the setting that Graham has to decide on and set.